**Organization profile (grant-rfp-writer skill)**

The organization profile is the record that the grant-rfp-writer skill works from. The skill belongs to Anthropic's Small Business plugin, kept in the anthropics/knowledge-work-plugins GitHub repository. The profile is built once, and every later step of the skill reads it. The skill's reference file, `org_profile.md`, states the cost of skipping it: "Without it, every search is guesswork and every go/no-go is slow." A go/no-go is the decision on whether to pursue an opportunity.